A solo developer named Tomás is building a recipe assistant on weekends. He has decided that it should run on `claude-haiku-5-5`, yet the copy of ClaudeForFoundationModels he installed at the end of September does not include that model. He wonders whether he mistyped the name.

The spelling is right, and the installed version is the cause. ClaudeForFoundationModels, from the anthropics/ClaudeForFoundationModels repository, gained `claude-haiku-5-5` in version 0.2.3, which was released on 2026-10-07. The newest release available at the end of September was 0.2.2, dated 2026-09-28, and it came before that addition. Tomás needs to update his dependency to 0.2.3, the release in which the model arrived. Adding `claude-haiku-5-5` was the one feature listed for that version.